A developer rewrites how Anthropic's Terraform provider imports an existing resource. The compatibility job passes, and he is tempted to treat that as proof that imports still work.

The pass does not show that. `tfcompat`, the breaking-change check in anthropics/terraform-provider-anthropic, runs offline and only has Terraform validate and plan. It cannot detect anything that calls the API: `Configure`, read, create, update, delete, and import. His change falls in that list, so it needs checking some other way.

Two other limits are worth knowing before relying on a result. The tool cannot detect the contents of files that the provider reads. It also cannot detect the behavior of Terraform versions other than the one it ran with. It requires Terraform 1.15.0 or later, and a clean run speaks only for the version that was used.